**When a tenant is too large for one query**

A statewide IT office has set up about 600 organizations in its Claude for Government tenant. Rafael, a data engineer there, asks for October's estimated cost for all of them in one call and receives a 400 error with the code `too_many_organizations`.

He is using a tenant usage key, a beta key that reads usage and estimated cost across a tenant's organizations through the Analytics API. A request that covers more than 500 organizations returns this error. The fix is to name up to 100 organizations in `organization_ids[]`:

```http
GET https://<claude-for-government-host>/gateway-api/v1/organizations/analytics/cost?starting_at=2026-10-01T00:00:00Z&ending_at=2026-11-01T00:00:00Z&group_by[]=organization_id&organization_ids[]=org_00000000-0000-0000-0000-000000000000
x-api-key: <your-tenant-usage-key>
anthropic-beta: analytics-usage-cost-2026-08-24
```

Rafael covers the tenant in batches of 100 or fewer. He has to keep his list current, because an organization that he doesn't name, such as one created later, is left out of the response without an error.